**The moment a reply's spend changes category**

When Claude invokes a tool or skill from the Claude Science plugin while answering in a chat, everything remaining in that reply falls under Claude Science spend. This switch doesn't happen in every case. If the plugin use took place before December 18, 2026, or the organization operates under restrictions such as HIPAA or customer-managed encryption keys, the usage is recorded as Chat or Cowork spend.